"The local-sessions index cannot currently evaluate retention overrides for this page. Try again later." is a Compliance API 503 of type `overloaded_error`. It means that a retention or data-handling setting covering one or more local sessions in the requested range could not be evaluated yet. The retrieve and messages endpoints say `for this session` where the list wording has `for this page`. The cause lies in the data and settings of the organization that ran the session, not in load, so it can persist for an extended period. Do not keep a paginated walk open while waiting for it to clear.